**Pairing session: packaging an invoice template as a skill in Terraform**

Priya and Tom are writing an `anthropic_skill` resource with the Anthropic Terraform provider. The resource publishes a folder of files as a skill.

**Tom:** One of the files is a PNG logo. Do I paste it into the configuration somehow?

**Priya:** No. A `file` block takes `path`, the file's location inside the skill, plus exactly one of two arguments. `content` holds text that you write inline. `source` points to a file on disk, and binary files work there.

```hcl
file {
  path   = "invoice-layout/SKILL.md"
  source = "skills/invoice-layout/SKILL.md"
}
file {
  path   = "invoice-layout/logo.png"
  source = "assets/logo.png"
}
file {
  path    = "invoice-layout/footer.txt"
  content = "Payment is due within 30 days."
}
```

**Tom:** Why does every `path` begin with `invoice-layout/`?

**Priya:** All the paths have to share one top-level folder, with `SKILL.md` directly inside it. That folder's name must also equal the `name` in the `SKILL.md` frontmatter, so ours says `invoice-layout`.

**Tom:** If finance prefers `billing-layout` later, we just edit it?

**Priya:** Settle the name now if you can. Editing the `name` in `SKILL.md` replaces the skill, and so does editing `display_name`. A replacement deletes all of the skill's versions.

**Tom:** Would Terraform simply go ahead?

**Priya:** Not while `deletion_protection` is on, and it defaults to `true`: the plan fails. You have to switch it off before making either edit. The provider reads that setting from state, so switching it off needs its own apply first.